# True or false: Claude Tag Bundle credentials

These statements concern the credentials that a Claude Tag Bundle stores so Claude can call outside services from Slack. They are managed with the Claude Tag API, which is in beta (header `experimental-claude-tag-2026-10-21`) and restricted to Claude Enterprise organizations.

**"For a `bearer` credential, I send only the raw token as the header value."**
False when the service expects a scheme. Write the header's whole value, including a scheme such as `Bearer`. In the Python SDK:

```python
import os
import anthropic

client = anthropic.Anthropic()
secret = os.environ["BILLING_API_KEY"]

client.beta.organization.claude_tag.bundles.credentials.create(
    "capp_011CZkZjLP1cWxj5EtMmdgbq",
    display_name="Billing API",
    allowed_hosts=["billing.example.com"],
    auth={
        "type": "bearer",
        "headers": [{"name": "Authorization", "value": f"Bearer {secret}"}],
    },
)
```

**"The call succeeded, so the key is valid."**
False. The API doesn't check the secret with the service. Give it about a minute, then ask Claude to use the service in a channel that has the Bundle attached.

**"Only the admin who added the credential can trigger it."**
False. Everyone who can work with Claude where the Bundle is attached can have Claude use the credential. Limit the secret to the access that Claude needs.

**"Listing shows credentials that a colleague added in claude.ai."**
True. `client.beta.organization.claude_tag.bundles.credentials.list("capp_011CZkZjLP1cWxj5EtMmdgbq")` includes credentials added outside the API, which makes it useful for audits and for finding an ID.

**"I must request each page of that list myself."**
False in Python. The list is paginated and ordered newest first, and looping over the result retrieves more pages as needed.